A weekend support agent is about to paste a researched answer into a customer reply and wants to know whether it rests on company documentation or on something found online.

Anthropic's customer-support plugin handles this in its customer-research skill. When connected sources are insufficient, the skill tells Claude to be transparent about limitations and offers two example statements. For an answer drawn from the web alone: "This answer is based on web research only — please verify against your internal documentation before sharing with the customer." For an answer that lacks official backing: "I found a possible answer but couldn't confirm it from an authoritative internal source." If the agent sees the first, his next move is to check internal documentation before sending. The second tells him the answer is possible but unconfirmed.